**SEP-1036: the OAuth-specific capability that was rejected**

SEP-1036 is the Model Context Protocol (MCP) proposal, created 2025-07-22 and marked Final, that added a `url` mode to elicitation so that servers can direct users to a URL for out-of-band interactions. Its authors considered creating a capability specific to external (third-party) authorization with OAuth. They rejected it in favor of URL mode elicitation, which is more general and supports multiple use cases. The proposal records the design as accepted and does not reflect later protocol changes.